Overload switching in Claude Desktop on third-party (3P), version 20.10192.0 or later, moves work to another model in the `inferenceModels` list only if that model's ID has the same region or route parts around its name. Work on `eu.anthropic.claude-opus-5` therefore continues only on other `eu.anthropic.` models. Work on a `global.anthropic.` model is the exception and can continue on any listed ID. The switch covers scheduled task runs, project chats, and the other chats and tasks of a project that has a project chat. Other chats, tasks, and Code sessions keep their model.